A `tool_use` loop for the Claude Messages API can skip any check for waiting server tools (server calls deferred until client tools finish) if it treats every `tool_use` response alike: echo `content` unchanged as the assistant message, reply with `tool_result` blocks only, and reuse the same `tools`. In later requests, `messages` should keep three distinct entries in sequence: the first response, your `tool_result` message, and the response that followed. Resumable Messages (beta) uses its own steps.